**Eighteen financial data tools in one plugin**

Eighteen tools make up one financial data plugin in the Claude marketplace. Counted by subject, two concern indexes, one concerns sectors and subsectors, three concern events, two concern equities, two concern filings, two concern watchlists, four concern company documents and two concern Third Bridge events. The plugin with this set of 18 tools is Aiera, which connects to Aiera's financial data APIs.